Several similarly named Secrets sit in a school timetable vendor's cluster. Once the engineer overwrites the setting that points at the leaked credential, how will he know which one to remove?

He writes the name down first. On a Helm install of an MCP tunnel in Claude Enterprise where the team stores the connect token itself, `tunnel.connectTokenSecret` in `values.yaml` names the Secret holding the token. Recording its current value is the first step of the replacement, because the final step deletes that recorded Secret.

The old Secret still contains the leaked token. After `tunnel.connectTokenSecret` points at the new Secret, he must never set the old name again, and he must not roll back to a revision that names it.